**Someone on my team changed the link settings on a Claude Design project. Can I see what the link allowed before they touched it?**

Yes. The Compliance API activity feed (`GET /v1/compliance/activities`) logs the change as `design_project_sharing_updated`, and two optional fields hold the earlier state. `previous_link_permission` says what people opening the project through its link could do before the change, and `previous_scope` says who the link was set to work for.

Read `previous_scope` with care. It is the setting stored on the project, and organization-level settings can further restrict who the link actually admitted. It can also hold the legacy value "public". Compare both fields with `new_link_permission` and `new_scope` on the same activity to see what moved.